**Google Cloud KMS key as a Claude API external key: what goes in the body?**

Two fields inside `provider_config`. When calling the beta Create External Key endpoint (`POST /v1/organizations/external_keys`), set `type` to `"gcp"` and set `key_name` to the full resource name of the Cloud KMS key. This shape is the `BetaGCPExternalKeyConfig` object.

```json
{
  "provider_config": {
    "type": "gcp",
    "key_name": "<full resource name of the Cloud KMS key>"
  }
}
```

A body like this one, with no `user_profile_id`, is right only for your organization's own key. For a customer's key, add that customer's `user_profile_id` at creation, since it can't be added afterwards. The returned `BetaExternalKey` has a `provider_config` with the same `type` and `key_name` fields.